The `max_` update types in a `platform_workspace_updated` activity are workspace limits. There are four of them: `max_api_key_age_hours`, `max_api_keys`, `max_members` and `max_oauth_apps`. They appear as the `type` of an entry in the activity's `updates` array, returned by `GET /v1/compliance/activities` in Anthropic's Compliance API. For these types, an empty value means that the workspace has no such limit. The entry below shows a limit being removed.

```json
{"type": "max_members", "previous_value": "25", "current_value": ""}
```